**Anything to do before and after an admin session with the `ant` CLI?**

*I usually have five terminals open and would rather not surprise myself.*

Yes, because the sign-in has effects beyond the terminal where you type it. Running `ant auth login --profile admin --admin` to manage a Claude organization makes `admin` the CLI's active profile, and your other shells use that profile too. Clients there that rely on the active profile, such as `ant` itself, can run as an admin until you switch back.

Before signing in, record your current profile, which an asterisk marks:

```bash
ant profile list
```

After the admin work is complete, clean up by undoing what the sign-in commands changed, including the active profile.